A data engineer named Tomás runs a nightly TypeScript job against Claude Platform. He holds the ID of one list kept under the user profiles API, and what his job needs is the content of that list. He is about to write a raw HTTP request for it.

No hand-written request is needed. In the Anthropic TypeScript SDK, the beta method `client.beta.userProfiles.eligibilityLists.download(eligibilityListID, { ...params })` fetches the content of an eligibility list. It calls GET /v1/user_profiles/eligibility_lists/{eligibility_list_id}/content, and its return type is `Response`. That sets it apart from `retrieve` in the same group, which calls the path without `/content` and returns a `BetaEligibilityList`. Tomás passes the list's ID first and the request parameters second.

```ts
// client: the SDK client; params: request parameters
const response = await client.beta.userProfiles.eligibilityLists.download(
  eligibilityListID,
  { ...params },
);
```